Keyboard shortcuts drive most of an online slide editor, so a sales team's deck-updating agent must select all, confirm dialogs, erase characters, and sometimes keep a key down.

In Claude's browser use tool (`browser_toolset_20260801`), the `key` member reads `text` in three forms: a single key (`"Enter"`), a chord joined with `+` (`"ctrl+a"`), or a space-separated sequence (`"Backspace Backspace"`). Its optional `repeat` runs from 1 to 100 and defaults to 1. This `key` input presses Backspace twelve times:

```json
{ "text": "Backspace", "repeat": 12 }
```

Keeping a key or chord pressed is the job of `hold_key`, which takes `text` plus a `duration` of 0 to 30 seconds. The team's application parses these inputs and performs them in its own browser. It also validates the ranges, because the API states them to Claude but doesn't enforce them.